IT teams checking how Claude reaches a legal department's records can consult the technical docs at https://docs.sandstone.com/mcp, which cover the Sandstone connector. Access goes no further than the signed-in user's own workspace and permissions. The interface underneath is GraphQL: the connector operates through the Sandstone API, according to Sandstone's listing on the Claude marketplace.